The iubenda plugin for Claude, listed in the Claude marketplace as "iubenda: Privacy policy & cookie banner", has eight retrieval tools in addition to the scan tool `get_scan`. Every one of them begins with the `get_` prefix:

```
get_site
get_user
get_pricing_package
get_privacy_cookie_policy
get_terms_conditions
get_cookie_solution
get_pcp_service
get_site_pcp_service
```

Note that `get_pcp_service` and `get_site_pcp_service` are two separate tools with similar names.